Four phases structure Anthropic's Claude Code skill for building on Claude Managed Agents. It opens with "interview", moves to "stage & launch", continues with "grade & iterate" and ends with "run without you". Bundled with the phases are references for verified API call shapes and interview mapping, together with an overview template and an examples bank. All of this forms the main launch-your-agent skill, located in `.claude/skills/launch-your-agent/`.